The `trigger` setting of `clear_tool_uses_20250919` holds a threshold, and the Claude API starts clearing old tool results once the prompt exceeds it. This strategy belongs to context editing, a beta feature that needs the `context-management-2025-06-27` header. The threshold can be expressed in `input_tokens` or in `tool_uses`. If you omit it, the value is 100,000 input tokens. This edit lowers it to 50,000:

```json
{
  "type": "clear_tool_uses_20250919",
  "trigger": {"type": "input_tokens", "value": 50000}
}
```